A person and an AI looking at the same task may notice different things. For that reason, the two should trade replies in a real chat when deciding who does which parts, instead of the person reciting statements or a list of answers. Claude Academy's AI Fluency Framework Foundations course gives this guidance for discussing a delegation plan with Claude in its exercise on the Delegation competency.